skills/CLAUDE.md, the guide for the Skills Cookbook in anthropics/claude-cookbooks, tells notebook authors to place a clear timing note before any cell that creates a file. Its reason is that file creation with Skills takes longer than typical API calls, and users may think the cell is frozen. The guide also says to keep examples simple and focused. Its sample note reads:

```markdown
**⏱️ Note**: Excel generation typically takes 1-2 minutes.
Be patient - the cell will show [*] while running!
```